**Where to confirm a feature's HIPAA status in Claude Enterprise**

To find out whether a feature is covered by the Business Associate Agreement (BAA), available but not covered, or disabled in HIPAA-ready Claude Enterprise, administrators consult one authoritative document. There are two ways to get it. One is to request access on the Anthropic Trust Center, where approval is automatic if the requester's domain matches an existing customer account. The other is to download it directly while going through the flow that enables HIPAA. This document, which also sets out technical specifications and implementation requirements in detail, is the Implementation Guide for HIPAA Entities.